**Q: Wrapper platforms and Zoom Video SDK: any extra check?**

Yes. The Zoom plugin's Video SDK Flutter 5-Minute Preflight Runbook, found in the anthropics/knowledge-work-plugins repository, states: "Wrapper platforms require JS/native bridge synchronization checks." In other words, where a wrapper layer sits over the native SDK, you should verify that the JavaScript side and the native side of the bridge stay in sync.

The runbook places this note in its first step, confirming the integration surface, next to the check that the app is a Video SDK custom session flow and not Meeting SDK. The wrapper comes up again in the runbook's decision tree, which links inconsistent behavior after an update to a wrapper/native SDK version mismatch.